Halfway through a setup call with a school-bus routing company, an engineer sees the token step refused with `unauthorized_client`. He spots the missing setting and wonders whether the customer must click through the approval screens a second time.

Not necessarily. In linked billing (Claude Platform OAuth, beta), the authorization code lasts 5 minutes, and this refusal doesn't use it up. He can correct the app's setup in the Claude Console and exchange the same code again.

A saved change can take a few minutes to reach `auth.claude.com`, so a second refusal calls for waiting and retrying. Only if the code expires first does the customer have to approve again.

A Console message that the service account no longer exists is a separate case with its own procedure. For any other cause, he should contact Anthropic support, or his Anthropic account team if he has one.